Repeating the background of a project to Claude, tracking new literature and judging a newly released model are three chores with a matching product each. A workspace holds Claude's knowledge of the research, an agent delivers a weekly report on new papers in the field, and a benchmark of five tasks reveals whether the new model does the scientist's work better. Learners construct all three in the Claude Academy beta course AI Fluency for Scientists.